**I run several Claude Code sessions. Will Claude Duet throw up a permission card every time it messages one?**

No. Claude Duet, Anthropic's proactive agent for work, can message your Claude Code sessions and projects without a permission card each time. Instead, Auto mode checks each message. It is designed to still ask you about significant requests, so some decisions continue to come to you. You can also start a project or a Claude Code session directly from the Claude Duet app and choose what it can read and act on.